Maryland Community Compass includes full zoning ordinance text as part of its Site Feasibility feature. Coverage extends to all 24 of Maryland's county-level jurisdictions and to more than 100 municipalities with independent planning authority. The platform's MCP server, which exposes read-only tools to Claude, has these zoning tools among its set:

```
list_zoning_jurisdictions
list_zoning_sections
read_zoning_section
search_zoning_text
lookup_zoning_and_context
```